The debug log in Claude Code records why a user's mod, a plugin that runs code inside Claude Code, was refused or didn't load. It has refusal lines for `allowManagedHooksOnly` and `disableAllHooks`, and a line from the built-in guard policy mod for `allowManagedModsOnly`. For a user-installed mod, the guard's line reads:

```text
refused by cc-plugin-sec-default: mods are limited to your organization's by policy (allowManagedModsOnly)
```